**One signup, two `uprof_` records**

Your onboarding code ran once, yet Claude Platform holds two records for the new end customer. A timeout can explain it: the SDK can retry a request that times out, and a single create call can then leave two user profiles behind. Deciding between them is simple, because only the ID returned in the response should be saved and sent in `anthropic-user-profile-id`. The other one is harmless, so you can leave it or delete it.